**Installing a newly published Claude Code plugin**

A plugin that has just been published to a marketplace can be installed in Claude Code with no separate, manual marketplace update beforehand. The reason is a change made in version 2.1.232, released August 13, 2026, which put a marketplace refresh at the start of the install. The command with this behavior is `/plugin install plugin@marketplace`.